Lena builds a trivia game that runs inside a web video session. When the quizmaster clicks "next question," her app has to pass a short piece of text to every player's browser, and sometimes to just one player's.

The Zoom Video SDK for Web offers `CommandChannel` as a feature client for sending commands as text. According to the API reference in the Zoom plugin's video-sdk skill (anthropics/knowledge-work-plugins), `send(text)` goes to all participants and `sendToUser(userId, text)` goes to one user. Both return `ExecutedResult`.

On the receiving side, `command-channel-message` fires when a command arrives, with the payload `{senderId, senderName, text, timestamp}`. Lena subscribes on the singleton client:

```typescript
const client = ZoomVideo.createClient();
client.on('command-channel-message', ({ senderId, senderName, text, timestamp }) => {
  console.log(senderName, text);
});
```

The channel's own status arrives through `command-channel-status`, whose payload is a `ConnectionState`.